Spelling out a tool twice in a request is optional when you override a built-in tool in Claude Managed Agents. The entry below, placed in the `configs` array of `agent_toolset_20260401`, identifies the tool by `name` only. The server works out the matching `type`, which is `"edit"` here, and every response shows that field. All entries take `enabled` and `permission_policy`; two of them, `web_fetch` and `web_search`, take web settings on top.

```json
{ "name": "edit", "enabled": false }
```